**A `configs` object that passes validation**

`configs` adjusts individual member tools on the Claude API's `browser_toolset_20260801` entry. Its keys must be member names, and each value may hold only `enabled` and `defer_loading`. All enabled members must share one `defer_loading` value, and at least one member has to remain enabled. Anything else returns `invalid_request_error`. This entry turns off a single member of the browser use tool:

```json
{
  "type": "browser_toolset_20260801",
  "configs": { "zoom": { "enabled": false } }
}
```